A slider in a bartending app lets users choose how hard Claude should ponder a cocktail substitution, from 0 up to 5,000 tokens. Testers who drag it to the right get good answers from Claude Sonnet 4.6 (`claude-sonnet-4-6`). Those who leave it near 600 see a crash, traced to this 400 `invalid_request_error` from the Claude API:

```text
thinking.enabled.budget_tokens: Input should be greater than or equal to 1024
```

The slider feeds `budget_tokens`, the fixed thinking budget of extended thinking, a deprecated setting for earlier models. That budget has a minimum of 1,024 tokens, and any lower value is rejected. The developer should start the slider at 1,024 so that the lowest position sends a valid request:

```json
{
  "thinking": {"type": "enabled", "budget_tokens": 1024}
}
```

Without interleaving in effect, `max_tokens` must also be greater than the budget.